Traffic to a retailer's older Model Context Protocol (MCP) server has grown, so a site reliability engineer starts three copies and spreads calls across them in turn. Clients connect, then follow-up calls land on copies that know nothing about them.

This symptom is what SEP-2575, "Make MCP Stateless" (created 2025-06-18), called the most critical issue with stateful MCP: load balancing. A client's session state is coupled to the one server instance that holds it. A simple stateless load balancer, such as L4/L7 round-robin, cannot be used, because it sends a client's requests to different backends that lack the correct session state. The SEP proposed removing the initialization handshake so that each request is processed independently. For what to implement today, she consults the current MCP specification, since the Final SEP is a historical record.